The removal schedule for session volumes in a Docker Compose stack of self-hosted Claude Managed Agents depends on session state, and removal takes every file in the volume.

- Archived: within about 1 hour.
- Deleted: within about 2 hours.
- Idle with no tool call waiting: 7 days after the last turn.
- Ended by a failure: 7 days after the last turn, even if you archive the session.

The volume is the session's `/workspace` storage.